"Automation undoes manual fixes" is the last of the common measurement traps in the `incident-investigate` checklist of Anthropic's claude-tag-oncall plugin. It says that a hand-applied config change that vanished within hours usually means deployment automation re-applied its template over it. The durable fix lands in the template, according to the checklist, while the manual change only buys time until the next apply.